**Opus 4.5 in Claude Code 2.0.51 and 2.0.58**

Opus 4.5 was added to Claude Code in version 2.0.51. That release also introduced Claude Code for Desktop (https://claude.com/download) and updated usage limits for Claude Code users to give them room to try the new model. At that point Pro users could purchase extra usage for access to Opus 4.5. Version 2.0.58 went further and gave Pro users access to Opus 4.5 as part of their subscription.